After moving to version 1.x of the `anthropic` Python SDK, a bike repair shop's parts-ordering service stops working at the one call that asks Claude for JSON in a fixed shape. That call builds a schema dictionary from a Pydantic class, `Order`, and passes it as `output_format`, a parameter that `beta.messages.create()` no longer has in 1.x.

The dictionary now belongs under the `format` key of `output_config`. If the call already passes an `output_config`, merge the key into it.

```python
# 0.x
client.beta.messages.create(..., output_format={"type": "json_schema", "schema": Order.model_json_schema()})

# 1.x
client.beta.messages.create(..., output_config={"format": {"type": "json_schema", "schema": Order.model_json_schema()}})
```

Because the shop already has the class, the beta `parse()` helper is usually the better choice. It takes the Pydantic class itself, with no schema dictionary to build:

```python
client.beta.messages.parse(..., output_format=Order)
```